Only two kinds of entry may come directly ahead of an operator instruction inside a Claude API `messages` array: a user message, or an assistant message whose end is server-tool use. An assistant turn that finishes any other way does not qualify. The very first slot, `messages[0]`, is ruled out too, and the opening prompt is sent through top-level `system`. These limits apply to the mid-conversation system message, the `role: "system"` entry accepted by supporting models (Claude Opus 5.6 and Claude Mythos 5.1, for example, but not Claude Sonnet 5) on supporting platforms.